Open-ended drafting tools and video generators both belong to the promptable class on Claude Platform, where an offering is promptable or non-promptable depending on what end customers can do. With the drafting tool, an end customer requests a document and then directs edits to any part of it, receiving text on any subject they steer it to. With the video generator, an end customer describes any scene and receives a video of whatever they described.